A 28% drop in cycle time across the organization and top performers reaching 5 to 7x their earlier output were among the engineering results Smartsheet reported. The company also compared engineers against peers on the same teams and found one group shipping 3x more code and merging 31% more pull requests. That group consisted of the 500+ Smartsheet engineers working with Claude Code.